The auto mode classifier charge notice, which ends with "However, this session isn't eligible.", pauses work when it appears at the Claude Code prompt. The action that Claude Code was about to check waits until you answer. Pressing **Enter** continues: the paused action and everything checked later in the session go through Claude Code's own classifier requests. These are billed as token usage as before, unless the API has stopped accepting them.